**An archived operator service account in Linked billing**

Archiving the operator service account, the only account that can bill a Linked billing app's customers, halts the app. Nothing can bill as the app, and `auth.claude.com` refuses every code exchange, until the app has a new operator service account. The Claude Console says that the service account no longer exists and displays a **Delete app** button. Deleting the app isn't necessary. Linked billing belongs to Claude Platform OAuth, which is in beta.